A courts reporter follows two things at once: a broad legal topic on which new rulings may appear, and one particular lawsuit whose record keeps changing. Checking both by hand takes up his mornings. He would like to be notified instead, and to end the notifications when a story is finished.

The CourtListener plugin for Claude, built and operated by Free Law Project, lets users set up alerts for new opinions or docket updates. A docket is a court's running record of a case. The plugin has four alert tools in two pairs. For search alerts, there are `create_search_alert` and `delete_search_alert`. For docket alerts, there are `subscribe_to_docket_alert` and `unsubscribe_from_docket_alert`. Each pair has one tool to start an alert and one to end it. The search pair suits the reporter's broad topic, and the docket pair suits the single lawsuit that he is covering.